A gym's scheduling bot has two jobs: it returns weekly class plans as JSON, and it calls a `book_class` tool. Its code assumes that any JSON or tool call present in a reply is safe to act on. The developer is upgrading to Claude Opus 5.6 and wants a rule for when to trust a reply.

The rule rests on the stop reason, the value that says why a response ended. With structured outputs (JSON that follows a schema) or strict tool use (tools with `strict: true`) on Claude Opus 5.6, it gets checked before anything else:

- A JSON output is used only when the stop reason is `end_turn`.
- Tool calls run only when the stop reason is `tool_use`.

The order matters because Claude Opus 5.6 can, rarely, stop with `schema_enforcement_failed` when a response doesn't match the schema. That response should be discarded and retried a limited number of times.